**The life of a risk detection review, from check to storage**

On a self-hosted Claude Managed Agents server, risk detection produces reviews of agent sessions. Following one review from start to finish shows who takes part and where the limits are.

**Start.** A check begins on its daily schedule, or at once when someone clicks **Run check** in the server's console. It works on sessions that are new or have changed. Very large sessions are skipped, so they produce no review.

**Exchange with Claude.** The server sends the session together with the agent's setup. The review is a call to Claude Haiku 5.5 through your inference provider, billed to your organization. Claude then sends its findings back to the server.

**Action.** When automatic pause has been turned on, the server next pauses agents that have several high-risk sessions. A pause stops the agent's running sessions, and Claude Haiku 5.5 can flag a session by mistake, just as it can miss behavior that was risky. Spend time reading findings for your own agents before you let the server pause them automatically.

**Delivery.** The server gives the team the results and alerts as the last step of the check.

**Storage.** The review is kept in your database. Its lifetime is separate from the session's: delete the session, and the review stays.

For example, a team deletes a test session a week after it was flagged. The session is gone, but the review written about it remains in the database. A very large session from the same week has no review at all, so the team would have to read that history directly.